Code that resumes token refreshes once a suspension is over has to check why each customer connection was paused. In Linked billing, a Claude Platform OAuth beta feature, a connection paused because a refresh got no usable answer is recorded as `lost` and stays paused. Only one recorded as `invalid_grant` is released. The flag to clear and the reason to inspect are `OnHold` and `HoldReason` in Go and C#, `onHold` and `holdReason` in PHP, Java and TypeScript, and `on_hold` and `hold_reason` in Python.